**Is the way Claude handles thinking in context and cache a beta thing, or Claude API only? We deploy on more than one cloud.**

It's neither. Thinking context and caching, meaning which earlier thinking blocks a model keeps, how they count against the context window and what invalidates the prompt cache, is stable on:

- Claude API
- Amazon Bedrock, including bedrock-runtime
- Claude Platform on AWS
- Claude Models on Google Cloud, both Anthropic managed and Google managed
- Microsoft Foundry

The feature is eligible for zero data retention (ZDR), with restrictions that apply to Covered Models. Which blocks are kept depends on the model: Claude Sonnet 5.5 keeps thinking from all earlier turns by default, while Claude Haiku 4.5 keeps only the turn in progress.